On her laptop, a data analyst runs an MCP server locally that draws interactive sales charts. She marked its main tool so teammates could open the charts without typing a request, yet no tile appears at claude.ai/artifacts.

The mark she added, a global entry point, works only for certain connectors. Claude lists an MCP App on the **Artifacts** page when the tool's connector is remote, so a local server never qualifies. The connector must also meet one of two descriptions: it carries the Verified label in the directory, or it is a custom connector. For the analyst, that means hosting the server remotely and adding it as a custom connector. A connector installed from a Community listing doesn't qualify. Claude shows no error for any of these cases.